Governing Claude the way an IT or security team governs the rest of its stack is the goal Anthropic states for a group of 28 integrations with security and compliance tools. Enterprise and API are the account types that the Claude changelog attaches to the announcement. The group is known as the Compliance API integrations, and some of them were in preview or coming soon when they were introduced.